**`work_secret`, `workSecret`, `WorkSecret`**

These three names are one argument in three SDKs for self-hosted Claude Managed Agents (beta). It gives a worker the secret that Anthropic issued for a session, taken from the work item that the SDK poller claimed.

| SDK | Poller | Item field | Method | Argument |
| --- | --- | --- | --- | --- |
| Python | `work.poller()` | `secret` | `handle_item()` | `work_secret` |
| TypeScript | `new WorkPoller()` | `secret` | `handleItem()` | `workSecret` |
| Go | `environments.NewWorkPoller()` | `Secret` | `HandleItem()` | `WorkSecret` |

The alternative to the argument is `ANTHROPIC_WORK_SECRET`, set in the environment of that session's sandbox.